A game-server moderation bot on Claude Opus 5.5 summarizes old history itself and keeps recent turns with their reasoning removed. It works until a deploy restarts the process. The bot reloads from its database, which still holds the reasoning, and sends different bytes than before.

Opus 5.5 has preserved thinking, so the Claude API checks each `thinking` block against the exact history before it. In client-side keep-tail compaction (a summary plus verbatim recent turns), the strip must be a deterministic function of the stored compacted transcript: every assistant turn older than the compaction boundary goes out without thinking. The same bytes then go out on every later request and after a restart.

Because this bot re-derives its transcript from a store that still holds the thinking, it needs a recorded marker to reach the same result each time.